Get Environment and Update Environment are operations of the Claude platform's beta Environments API that act on one environment identified by its ID. Get Environment uses `GET /v1/environments/{environment_id}` and retrieves that specific environment. Update Environment uses the same path with the POST method and changes the configuration of the existing environment.

```
GET  /v1/environments/{environment_id}
POST /v1/environments/{environment_id}
```